At an investment firm, the agents used by various teams rely on systems that someone has to build, and that job falls to engineering and data teams. Because they code with Claude and rework the firm's systems and data to make them usable by agents, no other team works with Claude as much as they do. This account of the back office comes from Anthropic's guide "The AI investment firm."